**As I understand it, Zoom's read scope for chat legal holds only lists matters, and downloading the files takes the write scope. Is that right?**

No, the read scope includes downloads. In Zoom's classic OAuth scopes, as listed in the Zoom plugin's `classic-scopes.md` reference, `chat_history_legal_hold:read:admin` has three associated APIs: List legal hold matters, List legal hold files by given matter, and Download legal hold files for given matter.

The write scope, `chat_history_legal_hold:write:admin`, lists those same three APIs and adds three that change the matters themselves: Add a legal hold matter, Update legal hold matter, and Delete legal hold matters. Listing and downloading appear under both scopes, while adding, updating and deleting matters appear only under the write one.